**Fixing an organization mismatch when connecting an account**

A new hire on a hospital's facilities team has clicked the account-linking button in Slack four times, and each time Claude messages her, "This workspace is connected to a different Claude organization." Clicking again changes nothing.

Claude Tag, the Claude app in Slack, needs a Claude account from the organization that the Slack workspace is paired with. The fix has four steps:

1. If the browser is signed in to a different Claude account, sign out at claude.ai.
2. DM `@Claude`.
3. Select **Connect Claude account**.
4. Sign in with an account from the paired organization.

If what she really wants is to use her own Claude organization in that workspace instead, signing in again won't achieve it. She has to ask a Slack workspace admin.